**Key rules in `BetaComputerToolsetConfigs`**

In the Claude API's beta Messages reference, `BetaComputerToolsetConfigs` configures the member tools of `computer_toolset_20260801` under three rules. Every member tool is an accepted key. Wherever a member's key is absent, that member's defaults apply. Unknown keys are rejected, because the object's field set is this toolset version's complete member set. Accepted keys are member names, for instance:

```
triple_click
type
wait
zoom
```